Claude Opus 5.5 and Claude Opus 5.6 differ in just one column of Anthropic's lineup comparison: the reliable knowledge cutoff, meaning the date through which a model's knowledge is most extensive and reliable. It is June 2026 for the legacy Claude Opus 5.5 and October 2026 for the current Claude Opus 5.6. The other columns match: 1M tokens of context, 128K max output on the synchronous Messages API, $4 input and $20 output per million tokens, adaptive thinking that is always on, and a `medium` default effort on the Claude API.